**I noticed a Deepgram folder while browsing Anthropic's Claude Cookbooks. Deepgram only does transcription, right?**

Transcription is one part of it, but the description is wider. The Deepgram README in the Claude Cookbooks (`anthropics/claude-cookbooks` on GitHub) calls Deepgram "a foundational AI company" and names four kinds of capability that it provides: speech-to-text, text-to-speech, text-to-text and language intelligence. Speech-to-text is the transcription you have in mind, while text-to-speech runs in the opposite direction and turns written text into speech. According to that README, these are the capabilities "you need to make your data readable and actionable by human or machines."